**I listed my Managed Agents sessions on Amazon Bedrock hoping to inspect each session's agent, but `agent` is tiny. Am I missing an option?**

That short form is what the list returns. In a response from the beta List Sessions endpoint (`GET /anthropic/v1/sessions`), a session's `agent` field holds just two values: the `id` of the agent the session was created from and the integer `version` of that agent.

```json
"agent": {
  "id": "agent_011CZkYpogX7uDKUyvBTophP",
  "version": 1
}
```

A session has its own copy of the agent. To read that copy, retrieve the individual session, using the list to find which session you need.